The Messages API and Claude Managed Agents are the two ways Anthropic offers to build with Claude. The Messages API gives direct model prompting access, and it is best for custom agent loops and fine-grained control. Claude Managed Agents is a pre-built, configurable agent harness that runs in managed infrastructure, and it is best for long-running tasks and asynchronous work.